**Q: How do I tell when a job in Claude Code calls for a workflow rather than a normal conversation?**

Two signals point to a dynamic workflow, which is a JavaScript script that Claude writes and a runtime executes in the background to orchestrate many subagents (workers Claude spawns).

The first is size: the task needs more agents than one conversation can coordinate. A 500-file migration is a typical case.

The second is repeatability: you want the orchestration captured as a script you can read and run again, instead of having Claude decide each step turn by turn.

Either reason is enough. Dynamic workflows come with all paid plans, Anthropic API access, Amazon Bedrock, Google Cloud's Agent Platform, and Microsoft Foundry; Pro users enable them from the Dynamic workflows row in `/config`.